`model.get_latent_representation()` returns the joint RNA-protein latent space of a trained totalVI model. The CITE-seq reference in the scvi-tools skill of Anthropic's Bio-Research plugin saves the result in `adata.obsm["X_totalVI"]` and uses it for clustering and visualization with scanpy (`sc`): neighbors are computed on that representation, followed by UMAP and Leiden clustering at resolution 1.0.

```python
adata.obsm["X_totalVI"] = model.get_latent_representation()

sc.pp.neighbors(adata, use_rep="X_totalVI")
sc.tl.umap(adata)
sc.tl.leiden(adata, resolution=1.0)
```